The default workspace is a consequential place to attach a customer-managed encryption key (CMEK) when a Claude Platform organization has legacy zero data retention (Legacy ZDR). As with any workspace that gets a key, retention can't be turned off there afterward. The warning specific to this workspace is that the restriction holds even for requests from people who didn't choose a workspace.